**What does `schema_compilation_rate_limit_exceeded` actually measure?**

*Saw this code on a 429 `rate_limit_error` from the Claude API. Is it about tokens, or requests per minute?*

It measures compile time. The API compiles each JSON output schema for structured outputs before Claude runs, and your organization has a share of compile time. This error code says the share is used up, for example because many different schemas were sent. Once that happens, schemas that were compiled before can get the error too, so switching to a familiar schema is no guarantee of success. You have two responses: retry later, or send fewer different schemas. On Amazon Bedrock and Claude Models on Google Cloud (Google managed), the same situation returns a 529 error instead.